On a Sunday night, the owner of a horoscope app concludes that it has been compromised and wants its Claude usage stopped immediately. The app authenticates with App Attest through Claude for Foundation Models, the beta Swift package for the OS 27 betas.

The fix is revoking the app integration, the Claude Console record behind the app's client ID. Open `platform.claude.com/keys/app-integrations`, which lists integrations from every workspace in the organization; the **Workspace** filter narrows it. At the end of the row, open the **More actions** menu (three dots), select **Revoke** and confirm.

Outstanding tokens are revoked, and devices can no longer request new ones. The step is permanent and covers every bundle ID in that integration, so sibling apps registered there stop too. Restoring access takes a new app integration and an app update passing its client ID to `.appAttest(clientID:)`.